SEP-2484 (created 2026-03-27) encourages authors of Model Context Protocol (MCP) SEPs to draft a conformance scenario before Core Maintainer review, but it does not require this. A conformance scenario is a set of executable checks for a proposal's normative requirements. The advice applies most to SEPs with complex behavioral requirements. Drafting the test early forces precision in MUST and MUST NOT language and brings out edge cases that prose glosses over. The step stays optional because a small SEP may not justify the upfront effort, and the test for a rejected SEP is wasted.